Before a first on-demand security review with `/security-review`, Claude Code should be on its latest version. Claude Code handles this by updating itself automatically, which delivers the newest features and security fixes. A developer who prefers to trigger the update by hand can do so with one command:

```
claude update
```

With the latest version in place, the security review can be run in the project directory.